**Q: I'm new to writing help center content and I always get stuck on the first line. Does Anthropic's customer-support plugin have a pattern for starting a step-by-step guide, or an article about fixing a problem?**

It does. The plugin's `/kb-article` skill, which drafts knowledge base articles, has every article start with a sentence that restates the problem or task in plain language. The wording depends on the article type. A how-to article, which gives instructions for a task, opens with "This guide shows you how to [accomplish X]." A troubleshooting article, which diagnoses and resolves a specific problem, opens with "If you're seeing [symptom], this article explains how to fix it." The bracketed part is replaced with the actual task or symptom.